The gateway VM is up and healthy, and Jonas now has to tell his fleet of session machines where it lives. Some are fixed, and some are launched on demand.

With Claude Code's self-hosted Agent Proxy (public beta), order matters. First he allows the hosts that sessions need, in a Claude Tag bundle that applies to those sessions. Only then does he hand out the address, `https://<proxy-host>:8443`, on every self-hosted runner and every orchestrator, the process that starts on-demand runners. Either form works:

- the flag `--agent-proxy-url`
- the environment variable `SELF_HOSTED_RUNNER_AGENT_PROXY_URL`

The on-demand machines need an extra step. The orchestrator's `spawn-runner` hook receives the address in `SELF_HOSTED_RUNNER_AGENT_PROXY_URL`, and Jonas's hook must set that address on each runner it starts.